**So whenever the mood changes in the oncall-kit weather routine, better or worse, it posts straight away?**

Only when it gets worse. The fictional `weather-week.md` example in anthropics/oncall-kit handles the two directions differently. The mood is the routine's health label, such as `sunny` or `overcast`. A worsening mood posts immediately under gate 6, one of the routine's posting conditions, as on Tue 14:10 with the trigger "now overcast (was sunny)". An improving mood is held until a second cycle confirms it:

```
Tue 15:30  full cycle · mood computed partly_cloudy · HELD (improvement
           needs a confirming cycle) · skip
Tue 15:50  full cycle · hold confirmed · POSTED · trigger:
           "now partly_cloudy (was overcast)"
```

Here the improvement was computed at 15:30 and reached the channel at 15:50.